**What's the highest effort level I can use on Claude Opus 5 while thinking is off?**

`high`. Claude Opus 5 has thinking on by default, and you can disable it only at effort `high` or below. Effort is the setting that controls how much the model thinks. If a request contains this:

```text
thinking: {"type": "disabled"}
```

and also sets effort to `xhigh` or `max`, the Claude API returns a 400 error.

There are two ways to make such a request valid. Remove the `disabled` setting so that thinking stays on at `xhigh` or `max`, or keep thinking disabled and lower the effort to `high` or less.